**Stopping the stack leaves repository clones on the host**

A private repository that was cloned for a session can still be on the Docker host after you stop a self-hosted Claude Managed Agents stack running on Docker Compose. Volumes are removed by the stack, and no removal happens while it is stopped. Until the volume is gone, all members of the `docker` group on that host are able to read its contents. The volume in question is the one that holds the session's `/workspace` files.